Worried that a debugging aid might break checkout help, a developer at an event-ticketing site drafts a fallback that resends the request without the aid whenever the prompt comparison cannot finish.

No such fallback is needed for the comparison. Cache diagnostics on the Claude Messages API is best-effort and never blocks or fails a request. When diagnostic information is not available, the response reports `unavailable` as the `cache_miss_reason` type. When the comparison was still running as the response was serialized, it returns `cache_miss_reason: null`. The code only has to tolerate empty values. In the Python SDK, with `response` from a call that included `diagnostics`:

```python
if (
    response.diagnostics is not None
    and response.diagnostics.cache_miss_reason is not None
):
    print(response.diagnostics.cache_miss_reason.type)
```

Treat a pending result as inconclusive and check the next turn.